An on-call engineer, Aiko, cancels a slow tool call in Claude Code and expects her failure-alert script to report it. Nothing arrives, and she wonders whether the script is broken.

Her script is a `PostToolUseFailure` hook, a handler that Claude Code runs when a tool that began executing fails. Cancelling a running tool does not fire this hook. The interruption message is carried in the tool result instead.

The hook's input does have a related field, `is_interrupt`, an optional boolean. It is true when the failure reached Claude Code as an abort rather than as an error that the tool itself reported. Aiko can read it to separate aborts from tool-reported errors in her alerts, and because the field is optional her script has to cope with its absence. It will not give her a count of the tools she cancelled.